**Five questions from AWS administrators about Claude Platform on AWS**

Claude Platform on AWS controls access through AWS IAM, and its actions carry the `aws-external-anthropic` prefix. A principal is the IAM identity, such as a role, that a policy is attached to.

*Do I have to write my own policies?*
Not necessarily. AWS supplies five managed policies: `AnthropicFullAccess`, `AnthropicReadOnlyAccess`, `AnthropicInferenceAccess`, `AnthropicLimitedAccess` and `AnthropicSelfHostedEnvironmentAccess`. Every one of them applies to `Resource: "*"`.

*How do full access and read-only access differ?*
`AnthropicFullAccess` allows `aws-external-anthropic:*`, the wildcard over the whole namespace. `AnthropicReadOnlyAccess` allows `Get*`, `List*` and `CallWithBearerToken`.

*Who can open the Claude Console?*
A principal that holds the `AssumeConsole` action. The wildcard in `AnthropicFullAccess` covers it. `AnthropicLimitedAccess` includes it only under a condition, which the AWS Managed Policy Reference describes in its entry for that policy. You can also name `aws-external-anthropic:AssumeConsole` in a custom policy.

*Which policy belongs on the process that serves a self-hosted sandbox?*
Attach `AnthropicSelfHostedEnvironmentAccess` to whichever principal the environment worker authenticates as. No narrower managed policy is sufficient for a worker. Its six actions are `GetEnvironment`, `ProcessEnvironmentWork`, `GetSession`, `UpdateSession`, `GetSkill` and `CallWithBearerToken`.

*If I deny `CreateInference`, have I stopped all model calls?*
No. `CreateInference` authorizes `POST /v1/messages`, and `CreateBatchInference` authorizes `POST /v1/messages/batches`. Because these are two independent actions, a deny on one leaves the other open. Blocking model calls entirely takes a deny on both.